Amazon Bedrock's private endpoints, located in a customer's VPC (virtual private cloud), let a financial institution connect Claude to its internal systems while maintaining complete isolation. This is the account given in Anthropic's financial services guide to building autonomous AI agents. The guide calls the arrangement critical for sensitive use cases and names anti-money laundering analysis as an example.